**Q: When Claude Sonnet 5.6 says how long a job will take, whose working time is it talking about?**

A: Usually its own. When you give Claude Sonnet 5.6 a task, its time estimates usually assume that the model does the work itself. If people will carry out the work, an estimate built on that assumption describes the wrong worker.

Two additions to the prompt address this. Ask for a timeline when you need one, and say who will do the work:

```text
Plan the database migration and include a timeline.
Two engineers on our team will do the work.
```

Check prompts written for another model for this gap, since instructions can work differently on Claude Sonnet 5.6.